An IT administrator named Tomasz has spent half an hour clicking through his company's Claude for Enterprise admin settings. His manager heard that Anthropic can stop storing developers' Claude Code prompts and replies, and Tomasz assumes there is a switch for it somewhere.

No such switch exists. The feature is Zero Data Retention (ZDR), under which Anthropic does not store Claude Code prompts and model responses after the response is returned, except where needed to comply with law or combat misuse. The standard Claude for Enterprise plan does not include ZDR, and an administrator cannot enable it from admin settings.

Only qualified accounts can get ZDR, and Anthropic itself performs the enablement as a separate step. Tomasz should stop searching the settings and contact Anthropic sales or his company's Anthropic account team to confirm that the organization is eligible.